Each job in the Google Cloud example of Claude apps gateway maps to one service. Session state goes to a Cloud SQL for PostgreSQL instance that has only a private IP. Four values are kept in Secret Manager: the Postgres URL, the OIDC client secret, the JWT signing key, and the `gateway.yaml` configuration file. The image is pulled from an Artifact Registry repository at deploy time, and the container runs as a GKE Deployment or a Cloud Run service. A service account and an HTTPS front end that you supply complete the example.